**Decision guide: which Capability access option fits a Claude Enterprise custom role?**

On Claude Enterprise plans, a custom role defines the features available to members whose role is set to "Custom." The Capabilities tab of the role editor has a Capability access setting, available when you create or edit a role, with three options.

**Choose "All capabilities" when the role should have everything, including early features.** It grants every capability, those in beta and research preview among them. Computer use, the beta capability that lets Claude see the screen and use the apps a user allows, is included. Newly launched capabilities join the role automatically.

**Choose "All generally available" when the role should stay current without beta features being granted wholesale.** It grants every generally available capability and also picks up new ones automatically at launch. Computer use is left out, with one exception: these roles get it if they're left selected when you turn computer use on.

**Choose "Only selected" when each capability should be a deliberate choice.** Such a role holds just the capabilities that you select, so a new launch does not add itself.

You can revisit the choice later. In Organization settings > Roles, click the role, adjust its capabilities, and click "Save role." The same editor changes the role's name, groups, permissions, connectors, and models. Before saving, consider the reach of the edit: it affects every member of every group assigned to the role. Allow up to 15 minutes for the change to take effect, and tell members that they may need to refresh their browser.